**Our 700,000-word corpus was sized for a 1M-token window back in the Claude Opus 4.6 days. Does that estimate still hold?**

It doesn't hold for models on the current tokenizer, the component that splits text into tokens. That tokenizer was introduced with Claude Opus 4.7, and with it 1M tokens is roughly 555k words, or about 2.5M Unicode characters. Models before Claude Opus 4.7 fit about 750k words into 1M tokens.

Your 700,000 words sit under the older 750k estimate but well over the current 555k one, even though the window is still described as 1M tokens. Both word counts are approximations, so leave some margin when deciding how to split the corpus.